Guessing class names has cost a freelancer an hour. She maintains a gym-membership system with a C# front-desk app, a PHP signup site, and a Ruby job that writes class reminders, and all three call Claude.

The system is migrating from Claude Models on Google Cloud (Google managed) to Claude Models on Google Cloud (Anthropic managed), which is the Claude API run by Anthropic through a Google Cloud project. The exact replacements are these:

- **C#:** `AnthropicVertexClient` becomes `AnthropicGoogleCloudClient`.
- **PHP:** `Anthropic\Vertex\Client` becomes `Anthropic\GoogleCloud\Client`.
- **Ruby:** `Anthropic::VertexClient` becomes `Anthropic::GoogleCloudClient`.

In each codebase she installs the SDK package that provides the new client, then edits the code that imports and creates it. The project and workspace ID come from environment variables rather than being passed at creation.